**The Verification Portal's role after approval on Claude Platform**

The Verification Portal (portal.anthropic.com) is where an approved Claude Platform company completes setup for Enterprise Frontier Safeguards (EFS), which is in beta. The company opens **Enterprise Frontier Safeguards** under **Programs**, clicks whichever setup button appears there, for example **Finish setup**, and works through the prompts. Care is needed along the way, because the company can't reverse certain choices on its own. Linking an organization is one such choice, and selecting **Customer use** is another.